Working night shifts as a paramedic, Hana keeps meaning to look for a daytime role, and then two weeks pass without any progress. She wants regular nudges and searches that run on a schedule, and she wonders how much of the process could run by itself.

The job-search-automation skill of Recruiter BFF, a free job search plugin in the Claude marketplace, covers these requests. The listing says it sets up reminders and scheduled scans, and that it explains what a fully automatic job search would take. On full automation, then, what the listing describes is an explanation. The skill is used when the user says things like "remind me," "check in with me on Mondays," or "set up reminders." Hana could use the Monday phrase to get a weekly check-in.